On May 1, 2025, two colleagues at an architecture firm compared subscriptions. One paid for Claude's Pro plan, the other was on Max, and they wanted to know who could try the features announced that day.

Anthropic's announcement set out availability by plan. Integrations, which connect apps and tools to Claude, and advanced Research, which compiles cited reports from many sources, became available in beta on the Max, Team and Enterprise plans. Anthropic said they would soon be available on Pro. So the Max subscriber could start the beta that day, while the Pro subscriber had to wait. Web search was different: it became globally available on all Claude.ai paid plans, which covered both colleagues. A later update, dated June 3, 2025, added Pro for Integrations and Research.